`delivery_health` is a field that Claude Platform's telemetry destinations API returns in its responses, and `state` is another. The API works with the destinations added for OpenTelemetry API tracing. Its reference, which describes both fields among the other response fields, is located under the `api/beta/organization` path of the docs, at `https://platform.claude.com/docs/en/api/beta/organization/telemetry_destinations.md`.